One client-side implementation and one server-side implementation, built independently and interoperating, together with a conformance scenario, are what a Model Context Protocol (MCP) extension needs in order to leave Beta for Stable. The proposal that makes this move is the second Extensions Track SEP. An extension bound for the core specification takes a different route, a Standards Track SEP. Until either happens, the Beta extension maintains a public record of the implementations it knows about and what their feedback was.